`POST /anthropic/v1/memory_stores` is the Create a Memory Store endpoint of the Claude API beta on Amazon Bedrock. It creates a Managed Agents memory store, which is a named container for agent memories. The request goes to the Bedrock host `https://bedrock.$AWS_REGION.amazonaws.com`, where `$AWS_REGION` stands for your AWS region.

```
POST https://bedrock.$AWS_REGION.amazonaws.com/anthropic/v1/memory_stores
```